`/v1/compliance/apps/projects` is the projects path of Anthropic's Compliance API. A GET on it lists project metadata with filtering, sorted chronologically in ascending time order by `created_at`. Adding a `{project_id}` addresses one project: GET returns its detailed information, and DELETE deletes the project for compliance purposes.

```http
GET /v1/compliance/apps/projects
GET /v1/compliance/apps/projects/{project_id}
DELETE /v1/compliance/apps/projects/{project_id}
```